Standard breakpoints of 768px and 1024px often miss the widths where content really wraps or overflows. For that reason, an existing layout's breakpoints should be audited against what the content needs instead of against generic device sizes. In a codebase with multiple stylesheets, the prompt "find rigid layouts and suggest flexible alternatives" sets off a project-wide examination of inflexible flexbox patterns, fixed-width containers and grid configurations. The prompt is meant for Claude Code, and the advice is Anthropic's, from its October 10, 2025 article "Build responsive web layouts".